**Does turning on dynamic workflows in Claude Managed Agents come with its own separate rate-limit pool?**

It doesn't. Dynamic workflows (beta) lets an agent write workflows and start runs of many agents, and a run's work draws on limits your organization already has, in two places.

Model requests from the run's threads count toward your Messages API rate limits for whichever model each thread uses, together with your other traffic on that model. Leave room for a run in those limits, or request higher ones.

Your own client's requests count too. Retrieving or listing the session, its threads and their events uses the read limit for Managed Agents endpoints. Follow the run on the session's event stream instead of polling for changes.